**Why can't existing members attach their Claude login with a simple hyperlink? It seems harmless.**

Someone can trick a user's browser into logging in to the wrong account, for example with an emailed sign-in link. If you link Claude to that account, the user's later sign-ins go there.

To add Sign in with Claude (beta) to a logged-in account, start from a `POST` form, not a plain link. Cover the form with your cross-site request forgery (CSRF) protection, using a token tied to the session. Show the account's verified email address on the form so the user sees which account it is. Also stop other sites from showing the form in a frame.